At a bike-courier dispatch company, DNS edits go through an operations colleague who handles requests once a week. The developer adding a Claude-account login would rather hand over the needed change now than discover it at submission time.

That is possible. Publishing a Sign in with Claude (beta) OAuth app can require proof of domain control through a DNS TXT record, and the record is available early from the **Prove your domain** step in the checklist on the app's page in the Claude Console. The same step lets her set the homepage.

The TXT record goes wherever the domain's DNS is managed. She then clicks **Check**, and in the submission dialog she clicks **Continue** after the domain reads **Proven**. A DNS change may need as long as 48 hours to take effect, so she should start well ahead of the go-live date.